**Can I treat `max_tokens` the same as `pause_turn` and simply fire the conversation off again? It'd simplify my advisor loop.**

Don't. In a loop using the advisor tool (beta, Claude API), `pause_turn` means a server tool call is pending and re-sending lets the API finish it. A `max_tokens` stop means the response was cut off. Re-sending with that truncated assistant turn as the last message counts as a prefill, and Claude 4.6 and later models reject prefills. You have two ways to recover. Remove the truncated turn from `messages` and retry with a higher `max_tokens`. Alternatively, if the turn contains no `tool_use` block, keep it and add a new user message to continue the response.